`input_tokens` plus `output_tokens` from the last response's `usage` estimates the size of the next Claude API request, which helps decide when to run on-demand compaction (beta `compact-2026-09-04`). With prompt caching, `input_tokens` covers only what follows the last cache breakpoint, so `cache_read_input_tokens` and `cache_creation_input_tokens` join the sum. In Python:

```python
usage = response.usage
conversation_tokens = (
    usage.input_tokens
    + usage.output_tokens
    + usage.cache_read_input_tokens
    + usage.cache_creation_input_tokens
)
```